**Q: How do I abort a Ruby agent loop as soon as one of my tools fails, instead of letting Claude carry on?**

Step the Ruby SDK's beta tool runner yourself with `next_message`. By default it passes errors to Claude as tool results with `is_error` set, but you can inspect the newest message before the next request. Here `runner` comes from `client.beta.messages.tool_runner`:

```ruby
loop do
  message = runner.next_message
  break unless message

  tool_results = runner.params[:messages].last

  if tool_results && tool_results[:role] == :user && tool_results[:content].is_a?(Array)
    tool_results[:content].each do |block|
      if block[:type] == :tool_result && block[:is_error]
        raise "Tool failed: #{block[:content]}"
      end
    end
  end

  puts message.content
  break if message.stop_reason != :tool_use
end
```

The role and Array checks confirm that the last entry can hold tool results. Raising halts the loop; logging in its place lets Claude handle the error. The loop exits on a nil message or a stop reason other than `:tool_use`.